The Service accounts page in the Claude Console (`platform.claude.com/keys/service-accounts`) is where service accounts are added to Claude Platform workspaces. Select **Add to workspace** in the account's menu or on its own page. Filtering the list by workspace shows which accounts a single workspace contains. To add an account, you must be an organization admin, or an organization developer who is a Workspace Admin in that workspace.